**Which models get checked when async tools are enabled?**

*Before I enable `async_tools` on Claude Managed Agents sessions, I want to audit my models. My agent has a model override, three predefined agents in its list (one is never actually started) and an advisor. Which ones count?*

When you create a session with async tools enabled, the API checks support as follows:

- **The agent's model:** checked after any overrides, so audit the overriding model.
- **Each predefined agent that the agent lists:** checked, including one that the session never starts. All three of yours count.
- **The advisor's model:** not checked.

If a checked model lacks support, the create fails with a 400 and `error.details.error_code: "async_tools_unsupported"`.